**What the `ant` CLI is and how it differs from `curl`**

Anthropic's command-line tool for the Claude API is a binary named `ant`. It presents each API resource as a subcommand, so the Messages API, for example, is reached through `ant messages create`. The tool also formats output, filters responses, and accepts YAML or JSON files as input.

A developer who already calls the API with `curl` will notice four differences.

The first concerns request bodies. With `curl`, the JSON is written by hand. With `ant`, the body is assembled from typed flags or from YAML supplied on stdin.

The second concerns files. When a string field should hold the contents of a file, an `@path` reference tells `ant` to inline that file into the field.

The third concerns reading results. A `curl` pipeline often ends in a separate program such as `jq` to pull out one value. The `ant` CLI has a built-in `--transform` query, which uses GJSON transforms, to extract response fields without a second tool.

The fourth concerns lists. Endpoints that return lists are paginated automatically by `ant`, so the caller does not request each page in turn.

Typed flags look like this in a minimal call:

```bash
ant messages create \
  --model claude-opus-5-6 \
  --max-tokens 1024 \
  --message '{role: user, content: "Hello, Claude"}'
```

The model, the token limit and the message each have their own flag, and the command prints the full API response object.